**I learn best from examples. What different outcomes might one organization give on the first run of the Compliance API's daily Security posture check?**

Take three controls, comparing what your SIEM stored with the endpoint's response:

- `directory_sync_enabled`: the stored activity is `attested` with `accepted_risk`, created at `2026-10-20T15:04:00.220114Z`. The response shows `failed_check_accepted_risk`, `in_force`, and the same `attested_at`. This is decision table row 1, a Match.
- `allowed_invite_domains`: nothing is stored, and the response shows `descriptive` with `attestation` `null`. Set-aside rule S4 skips it.
- `oauth_conditional_access`: nothing is stored, and the response has an `attestation` with `state` `review_due`. This is row 10, Look into. Since it is your first run, store a placeholder (a stand-in for the missing activity) at once, with no review.